The payments squad at a food-delivery company has just closed its write-up on an outage traced to a change made with Claude Code. Yusuf, who ran the response, worries that the lesson will sit in a document until the same mistake comes around again.

Continuous evals give that lesson a permanent place. An eval is a task prompt plus the checks that define an acceptable result, and the suite of evals runs Claude Code non-interactively in CI. Under the practice in Claude Academy's AI-native SDLC playbook, each production incident gets an eval. The team that owned the incident writes it, so the job falls to Yusuf's squad.

The new eval is not removed once the fix ships. It stays in the suite as a regression test, running on the schedule and on any change to CLAUDE.md, skills, or hooks.